**Briefing: the Agent Battle event server and what happens when it fails**

**Role.** In Agent Battle, Anthropic's Claude Managed Agents workshop in the `anthropics/cwc-workshops` repository, the event server links players' Minecraft bots to their cloud agents. Bots dial outbound by WebSocket to `/relay/ws`, and each player's Managed Agent in Anthropic's cloud connects over MCP at `/p/<key>/mcp`. The leaderboard (`/api`), the projector's cast view (`/`) and the host's panel (`/admin`) live on the same server.

**Deployment.** The presenter runbook, `HOST.md`, begins its one-time setup of about 30 minutes with a deploy that follows `event/README.md`. It recommends Fly.io for three reasons: a stable URL, a restart button and a Tokyo region. Cloud Run and any Docker host are the alternatives. The host ends up with `EVENT_URL` and a self-chosen `ADMIN_KEY` that stays private, and verifies the deploy by signing in at `EVENT_URL/admin` and seeing the status cards load.

**Service failure.** A stalled cast view calls first for a tab refresh, then for a look at `EVENT_URL/api/config`. No response there means restarting the service from the hosting dashboard, which on Fly is `fly apps restart <app>` or the web UI button. Scores survive the restart thanks to a snapshot on disk or volume, and bots are back within seconds.

**Region outage.** When a whole platform region is down, the last resort is a replacement server. The host clones the repo on any machine and runs `./host.sh`, which prints a new `EVENT_URL` on a quick-tunnel. After the host updates `.env.event`, the repo file that holds the event's address, and pushes, participants run `git pull && ./setup.sh --restart`.